**The CKEditor plugin for Claude: scope and workflow**

CKEditor 5 is a rich-text editor that comes in a free edition and a premium edition. The CKEditor plugin, listed in the Claude plugin marketplace on claude.com, helps install, configure and integrate that editor in any JavaScript project, whichever of the two editions the project uses.

Getting CKEditor 5 running involves several linked tasks, and the plugin's listing describes it as handling the full setup workflow. One task is choosing how the editor reaches the project, and the plugin helps pick among three install methods: npm, CDN or ZIP. Another is selecting an editor type. The plugin works with five of them, which are Classic, Decoupled, Inline, Balloon and multi-root. The remaining tasks are wiring up framework wrappers, configuring the editor's own plugins and toolbar items, loading CSS, and setting license keys. License keys are covered for both the free edition, which is under the GPL, and the premium edition.

The listing also makes a claim about the quality of the guidance. It says that the plugin encodes CKEditor's official best practices and guards against common pitfalls. Four are named as examples: mismatched package versions, deprecated import patterns, duplicate imports, and SSR hydration errors, where SSR stands for server-side rendering. These are offered as illustrations of the mistakes the plugin watches for, not as a complete catalogue.